Sign-in credentials in Claude for M365, Anthropic's add-ins for Office apps, go to the services that the sign-in is for. Two exceptions involve Anthropic's server at `pivot.claude.ai`, the address that serves the add-in. First, a credential that an administrator puts in the query string of the manifest URL reaches that server each time the add-in loads, and the server's request logs record it. Second, a Vertex AI sign-in returns Google's one-time authorization code to `pivot.claude.ai` in the query string, where request logs can record it. That code cannot be exchanged for a token without the organization's OAuth client secret.